Prompt caching and the rules that govern it are taught on Claude Academy next to lessons on extended thinking, image support and citations. A learner using Claude on Vertex AI who needs any of these topics should open the course "Claude with Google Cloud's Vertex AI" and go to its sixth module, which is named "Features of Claude".